**Where a skill keeps schemas, policies and API documentation**

Company policies, database schemas, API documentation, domain knowledge and detailed workflow guides are material Claude should consult while working on a task. To keep a skill's main file, SKILL.md, lean, the skill-creator guide in the plugin-dev plugin for Claude Code places such documents in separate files that enter context only once Claude decides it needs them. Examples are `references/policies.md` for company policies and `references/mnda.md` for a company NDA template. Their home is the skill's `references/` directory.